# Three Kinds of Lindy Agent Compared

On Lindy, an AI-powered automation platform, Claude powers agents in three main categories: go-to-market workflows, customer support and executive assistants. Anthropic's case study of Lindy, which names Claude Sonnet 3.5 as the default model, gives one customer example for each category.

| Category | What the agent handles | Example customer | Reported outcome |
|---|---|---|---|
| Go-to-market workflows | Initial outreach and qualification | A SaaS startup | 40+ meetings booked monthly |
| Customer support | Resolving routine queries | A bootstrapped productivity tool | Over 70% of routine tickets resolved |
| Executive assistants | Scheduling and information synthesis | An executive founder | Daily briefings prepared and calendar conflicts managed |

The three examples also differ in what the people involved did with the freed time.

At the SaaS startup, a Claude-powered Lindy agent identified leads and personalized the first outreach. The sales team could then concentrate on high-value conversations and strategic account development.

The bootstrapped productivity tool used Lindy for 24/7 first-line support. With the agent resolving over 70% of routine tickets, its support team could turn to product feedback, customer success initiatives and sensitive situations that need human involvement.

For the executive founder, the case study offers a quotation instead of a number: "It feels like I'm delegating to a real team member." The founder was able to spend more time on vision, strategy and team development.

The 40+ monthly meetings are tied to the SaaS startup, and the ticket figure to the productivity tool. The ticket share counts routine tickets only.